# Worked example: two Telegram bots for Claude Code on one machine

A developer wants two Telegram bots on the same computer, each with its own token and its own allowlist. The tool for this is `telegram@claude-plugins-official`, one of Anthropic's channel plugins in the anthropics/claude-plugins-official repository. Its MCP server logs into Telegram as a bot, forwards whatever is sent to that bot to a Claude Code session, and gives Claude tools to reply, react or edit messages.

**Creating the bots.** The developer sends `/newbot` to @BotFather once for each bot. Both times BotFather requests a display name, shown in chat headers and free to contain spaces, and a unique username that ends in `bot`. A username such as `my_assistant_bot` turns into the link `t.me/my_assistant_bot`. Each bot comes with a token shaped like `123456789:AAHfiqksKZ8...`, and the developer copies it whole, leading number and colon included.

**Installing the plugin.** The install command is a Claude Code command, so the developer first runs `claude` to start a session and then enters:

```
/plugin install telegram@claude-plugins-official
```

**Separating the instances.** Running multiple bots on one machine, with different tokens and separate allowlists, calls for pointing `TELEGRAM_STATE_DIR` at a different directory for each instance. The developer therefore uses two directories, one per bot.

**Locking each bot down.** The default access policy is `pairing`, whose purpose is to capture user IDs. After pairing with a bot, the developer follows the plugin README's recommendation and switches it to `allowlist`, so that strangers who message it don't get pairing-code replies. Asking Claude to make the switch works, and so does the direct command:

```
/telegram:access policy allowlist
```